The prototype of a recipe app's ingredient extractor called Claude Haiku 4.5 directly on the Claude API, with `claude-haiku-4-5-20251001` saved in a settings file. Production runs on AWS, and the developer is rewriting the call for Amazon Bedrock's Converse API. Her plan was to copy the settings file over unchanged.

The model string has to change. Converse and InvokeModel belong to Bedrock's `bedrock-runtime` endpoint, where Claude Haiku 4.5 is identified by a Bedrock-style model ID instead of its Claude API ID.

| Where the request goes | Claude Haiku 4.5 model ID |
| :---- | :---- |
| Claude API | `claude-haiku-4-5-20251001` |
| Amazon Bedrock `bedrock-runtime` | `global.anthropic.claude-haiku-4-5-20251001-v1:0` |

The Bedrock-style form keeps the same name and date in the middle, with `global.anthropic.` in front and `-v1:0` at the end. Her production settings should hold that longer string, while the prototype keeps the shorter one.